Two weeks, two complaints from a release manager. One week's summary from a previous teammate glossed over a mistake that had happened before, and the next week's ran for pages although almost nothing had fired.

The `handoff` skill in Anthropic's On-Call Kit, which tells Claude how to write the weekly note for the incoming on-call, has a discipline rule for each case. A preventable repeat is never to be softened. Claude is told to write it plainly, and the skill's example is "2 auto-reverts, both preventable."

For a quiet week, the instruction is to say so in two lines and stop. The skill gives its reason directly: "Padding a quiet week erodes trust in loud ones." The release manager should expect a blunt line about repeats and a very short note when little happened.